**Q: Beginner here. I have `questions` (a Python list) and a cached system prompt called `shared_system`. How do I turn them into one Claude batch submission?**

Create one `Request` per question with a list comprehension. Anthropic's prompt-caching example for the Message Batches API uses `enumerate` so that each request gets a numbered `custom_id`, the label that identifies it in the results:

```python
message_batch = client.messages.batches.create(
    requests=[
        Request(
            custom_id=f"analysis-{i}",
            params=MessageCreateParamsNonStreaming(
                model="claude-opus-5-6",
                max_tokens=16000,
                system=shared_system,
                messages=[{"role": "user", "content": question}]
            )
        )
        for i, question in enumerate(questions)
    ]
)
```

All requests share `model="claude-opus-5-6"`, `max_tokens=16000` and `system=shared_system`. The question is the only user message in each one. The IDs come out as `analysis-0`, `analysis-1` and so on.